**Q: Screen automation for a legacy system in Claude for Manufacturing. Allowed?**

Only with a condition met first. Screen automation is Tier 6 on the seven-tier access ladder in the plugin's custom-connector skill, which describes it as a last resort. The skill recommends against it by default and says this is stronger than merely discouraging it. Before anything is built at Tier 6, the customer must give explicit, informed acceptance of its fragility.